**I pasted our Postgres connection string into the Claude apps gateway config and it dies at startup complaining about the URL. The string lists both of our database hosts and has the password inline. What's wrong with it?**

The Claude apps gateway can't parse it, so boot exits with `store.postgres_url in <path> is not a URL the gateway can read`. Versions before v2.1.290 print only a bare `Invalid URL` or `URI error` for the same problem.

Both things you mention can cause it: a URL that lists more than one host, and a password containing an unencoded `/`, `?`, `#`, or `%`. Name a single host in `store.postgres_url`, take the password out of the URL, and put it in the `store.password` key.